Debugging broken code or a misbehaving agent points to Sentry among Anthropic's partners for Claude tracing. A need to observe, evaluate, and secure agents points to Splunk, and a need for agent monitoring plus simulations points to Raindrop. Each of the three accepts the OpenTelemetry Protocol (OTLP), which lets it receive OpenTelemetry traces (complete records of single requests) from the Claude API and the Anthropic SDK.